**I pay for Pro and have an older Intel MacBook. I assume any Mac can run Claude Duet for Mac?**

No, an Intel Mac doesn't qualify. Claude Duet for Mac has three requirements:

- A Mac with Apple silicon running macOS 26.5 or later
- A supported plan: Pro, Max, Ultra, Team, or Enterprise in the private beta. On Team and Enterprise plans, Claude Duet must be turned on for the organization.
- A country where Claude Duet is available

Your Pro plan meets the second requirement, but the hardware fails the first. On Macs that can't run the app, use Claude Duet in the browser at claude.ai/duet.